**Symptom: string comparison on tool inputs fails with newer models**

"String comparison on tool inputs fails with newer models" names a Claude API tool use symptom in which equality or substring checks against the serialized arguments of a tool call stop matching. Its cause is that Unicode and forward-slash escaping differs between Claude model versions. The repair is to decode the text before comparing anything, using `json.loads()` in Python or `JSON.parse()` in JavaScript.

```python
import json

serialized_input = r'{"url": "example.com\/pricing"}'

# Fragile: depends on how the slash was escaped
print("example.com/pricing" in serialized_input)  # False

# Fix: parse, then compare
print(json.loads(serialized_input)["url"] == "example.com/pricing")  # True
```